Tool call frames carry Claude's tool calls to an AI security server, the HTTPS service that a Claude Enterprise organization runs to return allow or deny verdicts under Inference hooks. When Claude produces tool calls, Anthropic lists them in a single frame and posts it to the URL that already receives prompt frames (the requests holding the conversation transcript). Headers, signature, and top-level fields match the prompt frame's. The verdict applies to the frame as a unit, so the server has no way to approve one listed call while rejecting another.